Before each release, Daniel, a QA engineer at a travel startup, has to sign off on a feature that turns customer emails into support tickets using Claude. The team is debating designs, and his concern is simple: he wants to be able to check the feature piece by piece and see it run the same way from week to week.

He should argue for a workflow, which is a predefined series of calls to Claude. Workflows are far easier to evaluate and test than agents, where Claude plans its own use of tools, because the developer knows each exact step. Their execution is also more predictable and reliable. With the steps fixed as identifying the topic, rating the urgency and writing the ticket, Daniel can prepare test cases for each call to Claude separately.